Halfway through configuring a regulatory monitor, a solo practitioner gets called into a client emergency. He has already answered a dozen questions and does not want to lose them.

In the cold-start interview of Anthropic's regulatory-legal plugin, he can say "pause" (or "stop", or "let me come back to this"), and the skill has Claude save his progress. Claude writes a partial configuration to:

```
~/.claude/plugins/config/claude-for-legal/regulatory-legal/CLAUDE.md
```

At the top of that file goes a comment recording where he stopped:

```
<!-- SETUP PAUSED AT: [section name] — run /regulatory-legal:cold-start-interview to resume -->
```

Fields he has not yet answered get `[PENDING]` markers. These are distinct from `[PLACEHOLDER]` markers. The skill has Claude tell him about this option up front, so he knows before starting that running `/regulatory-legal:cold-start-interview` again later will pick up where he left off.